# Project Plan: Groundwork for a Claude Meeting-Notes Feature

This plan covers the work that precedes prompt engineering on a feature that uses Claude to turn meeting transcripts into action items. Today the team has no criteria, no tests and no prompt. Anthropic's prompt engineering guide expects all three, and advises establishing whatever is missing before the improvement work begins.

**Milestone A: define success.** Write a clear statement of what a good result means for this use case. The team might decide, for instance, that each action item must name an owner when the transcript gives one.

**Milestone B: make success testable.** Set up some ways to test output empirically against the Milestone A criteria. Anthropic's page "Define success criteria and build evaluations" supplies tips and guidance for both of these milestones.

**Milestone C: obtain a first draft prompt.** Prompt engineering needs a draft to improve. Since the team has none, it will generate one with the metaprompt recipe from the Claude Cookbook. The recipe is a prompt generator notebook, stored as `misc/metaprompt.ipynb` on the `main` branch of the GitHub repository `anthropics/claude-cookbooks`. To use it in Google Colab, open:

```
https://colab.research.google.com/github/anthropics/claude-cookbooks/blob/main/misc/metaprompt.ipynb
```

**Exit condition.** Prompt engineering is scheduled once three items exist: written success criteria, empirical tests against them, and a draft prompt. At that point each revision of the draft can be checked against the tests from Milestone B.